**A small delay after adding your own key**

Shortly after a sports analytics team put its own encryption key on a Claude Platform workspace, a developer noticed that reading and writing stored files felt slightly slower. She began searching recent commits for a regression.

The key setup is a plausible cause. With customer-managed encryption keys (CMEK), Anthropic encrypts stored data with data keys, and the team's key wraps (encrypts) those data keys. Because that key never leaves the team's key management service (KMS), each wrap or unwrap is a round trip to the KMS. Those trips can add a little latency to reading and writing stored data.

Key location is worth checking. On Claude Platform and Claude Enterprise, Anthropic processes all encryption operations in US regions, and a key outside the US costs some latency. Anthropic's setup instructions for each KMS name the lowest-latency regions.